`api://<APP_ID>/.default` is the scope to request with `DefaultAzureCredential` when an Azure workload that already uses the Azure Identity client library federates with the Claude API. `<APP_ID>` is the client ID of the audience app registration. The Microsoft Entra token obtained this way goes to the Anthropic SDK's identity token provider option (`identity_token_provider` in Python). It replaces direct requests to the Azure Instance Metadata Service (IMDS) or to the `IDENTITY_ENDPOINT` URL, since the library chooses the right endpoint on any Azure platform, including AKS with Entra Workload Identity.